`client.beta().vaults().credentials()` manages the credentials nested under a Managed Agents vault in the Anthropic Rust SDK's beta API. `create` and `list` call POST and GET on `/v1/vaults/{vault_id}/credentials`. `retrieve`, `update` and `delete` call GET, POST and DELETE on `/v1/vaults/{vault_id}/credentials/{credential_id}`, and `archive` POSTs to that path plus `/archive`. The return type is `BetaManagedAgentsCredential` for `create`, `retrieve`, `update` and `archive`, `Page<BetaManagedAgentsCredential>` for `list`, and `BetaManagedAgentsDeletedCredential` for `delete`.

```rust
// create_params: CredentialCreateParams
client.beta().vaults().credentials().create(create_params).await
// list_params: CredentialListParams
client.beta().vaults().credentials().list(list_params).await
```